A procurement specialist uploads a vendor's workflow package to Claude and finds he can't run it immediately. A different package he tried earlier was refused outright. His company is on the Claude Enterprise plan and has skill scanning turned on, which explains both.

A skill is a package of knowledge and workflows for Claude. With scanning on, each third-party skill that someone uploads or edits is checked for malicious content before it can run. Most scans finish in about one to two minutes, so for the new package he just waits, and he can expect another check if he edits it. The refused one was blocked by the scan. He can't use it until he fixes what was flagged and uploads it again.